# The `acceptEdits` permission mode in Claude Code

A permission mode determines which actions Claude takes in a Claude Code session without asking first. In a session running on your computer, `acceptEdits` is the mode in which Claude creates and edits files in your working directory with no prompt. While it is active, the status bar reads `⏵⏵ accept edits on`.

The mode moves review to a later point. You stop approving each edit inline and instead inspect the result afterwards, in your editor or with `git diff`. It is the right choice when that is how you prefer to check Claude's work.

Editing code often involves creating, moving and deleting files, so `acceptEdits` also auto-approves seven filesystem Bash commands: `mkdir`, `touch`, `rm`, `rmdir`, `mv`, `cp`, and `sed`. The approval has the same boundary as file edits. It covers only paths inside your working directory or `additionalDirectories`.

That boundary is tested against the place where a path resolves. Every path goes through a symlink check, so a write that resolves to a location outside the working directory and `additionalDirectories` is not auto-approved.

Several kinds of action can still raise a permission prompt in `acceptEdits` mode:

- Anything on a path outside the working directory and `additionalDirectories`
- Writes to paths that Claude Code treats as protected
- `rm` and `rmdir` commands that Claude Code recognizes as critical-path removals
- Any Bash command that is neither one of the auto-approved filesystem commands nor part of Claude Code's built-in read-only set